**Email reply: why an old attestation is still stored under ZDR for Claude Code**

Hi Marek,

You asked why Lena's attestation on the Security posture page in claude.ai still exists, given that we use zero data retention (ZDR) for Claude Code and our custom conversation retention period has passed since she made it. This is expected.

An attestation records how our organization stands on a security control, using one of three values: Completed, Accepted risk, or Failed. Lena's value is stored as a field, next to the control, the time she attested, any end date, and her account. The written answer she saved with it is the comment.

Neither setting you named removes either part. Under ZDR for Claude Code, Anthropic stores both the fields and the comment. When an organization's custom conversation retention period passes, both are kept.

You also wondered whether another data-handling setting would behave differently. On duration, no. Anthropic stores attestations under customer-managed encryption keys (CMEK), under ZDR for Claude Code, and under a HIPAA-ready Enterprise plan, and none of these shortens how long the fields or a saved comment are stored.

Switching Security posture off would not remove Lena's attestation either. Fields and comments are kept when the feature is turned off or is not available to an organization. During that time nobody can see or clear attestations or comments on the Security posture page, so turning it off would also take away our means of clearing it there.

Regards,
Ines